`review-crew / people (stacked)` is the check on which the pull request review crew (`pr-review-crew`, anthropics/claude-quickstarts) records the approval count for a stacked pull request, one that goes into another branch. Keeping it separate means a pass earned against another branch can never satisfy the default branch's required check. There is one exception. When GitHub itself keeps the stack and ties the pull request to a stack based on the default branch, that branch's required checks apply to every layer, and the crew sets `review-crew / people` instead.